Ilse, an executive assistant, is explaining Claude for Outlook to a new colleague. She says that since the chat history is stored locally, everything stays on the computer. The colleague asks whether that covers the emails Claude reads too.

Ilse has only part of the picture. Chat history in the Claude for Microsoft 365 add-ins (Excel, PowerPoint, Word, and Outlook) is stored locally in the browser, but the add-ins also send conversations to Anthropic. That includes the content Claude reads from open workbooks, documents, presentations, email, and calendar, plus any files the user attaches. An email thread that Claude reads in Outlook therefore goes to Anthropic as part of the conversation. Inputs and outputs are deleted from Anthropic's backend within 30 days of receipt or generation, except in cases outlined in the article "How long do you store my organization's data?".